**Missing amounts for Office Agent skills before 2026-06-18**

Office Agent attribution data begins on 2026-06-18, so `office_agent` product cuts for earlier dates carry null for both monetary amounts. An organization without spend reporting enabled also gets null for both. Such nulls should be kept apart from a returned "0", which is a real result: no overage was attributed in the case of `estimated_overage_spend`, while for `attributed_list_price` there was attributable usage and none of it went to this skill. Both fields belong to Get Skill Usage, which Claude Enterprise organizations call in the Claude API at `GET /v1/organizations/analytics/skills` with a `read:analytics` key.